The floor plan on the first page of a building inspector's PDF came out sideways, while every other page reads correctly. He needs to turn that page and no others. Anthropic's pdf skill, a guide that Claude loads for PDF work and that is published in the anthropics/skills GitHub repository, gives a one-line fix with qpdf, a command-line PDF tool:

```bash
qpdf input.pdf output.pdf --rotate=+90:1  # Rotate page 1 by 90 degrees
```

The command reads `input.pdf` and writes `output.pdf`. In `--rotate=+90:1`, the part before the colon gives the rotation of 90 degrees, and the `1` after the colon identifies page 1. Because the option names a page, it fits a document where only the first sheet is turned the wrong way. The inspector swaps in his own file names and opens `output.pdf` to see the plan.